**Response shape and ordering for List Tunnel Certificates**

*Writing a parser for the Claude API call that lists a tunnel's certificates. What are the top-level fields, and do the oldest or the newest come first?*

`GET /v1/tunnels/{tunnel_id}/certificates` returns two top-level fields. `data` is an array of `BetaTunnelCertificate` objects, ordered by `created_at` descending, so the most recently created certificates come first. `next_page` is a string or null: it holds the pagination cursor for the next page, and it is null when no more results remain. Your parser needs to accept both types for that field.

The endpoint is part of the Tunnels API, which is in research preview, requires the `anthropic-beta: mcp-tunnels-2026-06-22` header, and may change without a deprecation period.